**Why Claude Code runs PowerShell instead of Bash on a Windows machine**

On native Windows, Claude Code sends shell commands through its PowerShell tool if the machine lacks Git for Windows. The Bash tool needs Git Bash, and so does the Monitor tool. To get those two tools, install Git for Windows, the package that provides Git Bash; Claude Code then backs its Bash tool with Git Bash. The package is not a requirement for Claude Code itself, so you can skip it if you need neither tool.